**Q: Activation of my Amazon S3 bucket came back 400. Do I have to guess which role is misconfigured?**

The response tells you. When a check fails on the Admin API activate request for External Storage (customer-owned storage for Enterprise Frontier Safeguards, in beta), the 400 error has `error.details.error_code` set to `storage_verification_failed`. Read `error.details.failed_checks`, which lists every problem as an object with three fields: `check`, `role`, and `message`. Work through all the listed problems, then call activate again.

Treat `already_registered` separately. That check means another Anthropic organization has used part of the setup, or the bucket name is in use in a different AWS account, and it has its own fix.